A dental clinic's scheduling bot sometimes went quiet when a receptionist asked, "What time is it?". The contractor behind it had given Claude on Amazon Bedrock a datetime tool, a function that Claude can ask the application to run, but her Python code printed the first reply and did nothing more.

Looking at `response["stopReason"]` explains the silence. The value there was `"tool_use"`, the stop reason which means that the model wants to call a tool. Claude had paused so that her code could do the work. On seeing this value, the program should add Claude's response to the message history, run the requested tools, append the results as a user message, and call Claude again. It repeats those steps for as long as the stop reason stays `"tool_use"`, and it leaves the loop when any other value arrives.